**Q: Hi! My FAQ bot runs on Claude Haiku 4.5 with an 8,000-token thinking budget. Will it skip reasoning on simple questions, and will it burn all 8,000 on the rest?**

Neither is quite what happens. With extended thinking (the deprecated `thinking.type: "enabled"` setting on the Messages API), Claude Haiku 4.5 thinks at the start of every assistant turn, whether the question is hard or trivial.

How much it thinks varies. `budget_tokens` is a target, so Claude can stop well short of 8,000. It also isn't a cap, so don't treat it as a guaranteed ceiling. The only hard limit is `max_tokens`. To see what a given reply used, read `usage.output_tokens_details.thinking_tokens` in the response.